Turning a tested argument map into prose takes one follow-up request to Claude. Each cluster, a group of papers sharing a claim, becomes a paragraph, and each tension line, a disagreement between camps, becomes another. The text is a draft that the researcher then revises. What results is the "state of the debate" section of the literature review, with Claude's map acting as its outline.